# Whiteboard Interview: Streaming a Claude Agent in TypeScript

*An interviewer asks a candidate to sketch a tool-using assistant built on the Claude TypeScript SDK and Claude Opus 5.6.*

**Interviewer:** Users want live text, and your code needs the structured reply. Is that two API calls?

**Candidate:** One is enough. The stream has a helper for each need.

```typescript
const stream = client.messages.stream({
  model: "claude-opus-5-6",
  max_tokens: 64000,
  messages: [{ role: "user", content: "Hello" }],
});

stream.on("text", (delta) => process.stdout.write(delta));
const finalMessage = await stream.finalMessage();
console.log(`Tokens used: ${finalMessage.usage.output_tokens}`);
```

The `text` listener gets every delta string on arrival, and `finalMessage()` yields the complete `Anthropic.Message`.

**Interviewer:** Now Claude has tools and may need several turns.

**Candidate:** Then I would use the Streaming Manual Loop, the SDK pattern for agentic loops that stream. It takes the same pair, `stream()` and `finalMessage()`, and combines them with a tool-use loop.

**Interviewer:** Suppose you iterate over the events instead. Which one tells you why a turn ended and how many tokens it produced?

**Candidate:** `message_delta` reports both. On the wire, as a Server-Sent Event, its data can be `{"type":"message_delta","delta":{"stop_reason":"end_turn"},"usage":{"output_tokens":12}}`. I read `stop_reason` from `delta` and `output_tokens` from `usage`.

**Interviewer:** The connection drops in the middle of a sentence. What does the user have?

**Candidate:** Possibly incomplete content. The deltas already printed are only part of the reply, and a streaming application can't assume it received everything. I would handle that as a partial response, telling the user that the answer was interrupted instead of presenting it as finished.